A contractor notices that a script's credential for Claude for Government was pasted into a widely shared document. The Owner who created it is on vacation, and the team wonders whether they must wait for her return to shut it off.

They don't have to. The credential is an admin API key, which gives read-only access to an organization's audit events, usage reports, or both. Owners, Primary Owners, and tenant administrators can each revoke any of the organization's keys, no matter who made them. One of them opens **Settings > Admin API keys** in the organization admin portal, matches the last characters in the **Key** column, clicks **Revoke**, and confirms in the dialog. The effect is immediate and permanent.

Anthropic is also able to revoke a key, for example a leaked one, whether it was created in the organization admin portal or the tenant admin portal.